**What status means my batch is done?**

*I wrote `if (batch.processing_status === "completed")` from memory and that branch never runs. Anthropic TypeScript SDK, Message Batches.*

The value to compare against is `'ended'`. A Message Batch (a group of Messages API requests submitted through `client.messages.batches.create()`) has been processed when its `processing_status` field equals that string. Once it does, pass the batch's `id` to `client.messages.batches.results()` to get the output:

```typescript
if (batch.processing_status === "ended") {
  const results = await client.messages.batches.results(batch.id);
}
```

Keep in mind that `'ended'` describes the batch as a whole. Each entry in the results has its own `result.type`, so check that it is `"succeeded"` before you read that entry's `result.message`.